The `/demand-draft` skill, part of the litigation-legal plugin in Anthropic's claude-for-legal repository, requires each factual assertion in a demand letter to map to a document, date or witness. Anything not yet verifiable is marked `[VERIFY: specific claim]`. Where legal authority belongs, the skill tells Claude to insert a `[CITE: statute/section/case]` placeholder and not to invent citations. If the user supplied authorities in the intake, the record completed before drafting, Claude is to use them faithfully.